Before any numbered heading appears, an advisor reading the prep document gets a short overview of the household and a record of where the data came from. These two openers are titled Executive Summary and Data Note. After them the numbering starts with Client Snapshot and continues through Relationship Signals, Since We Last Met, Portfolio Review and Planning Opportunities. This layout is the one shown in the fictional Miller sample of `/pre-meeting` output, included in the Claude for Financial Advisors plugin by Anthropic.